The Claude for Outlook manifest is an XML file that lets an IT administrator deploy the add-in directly when deploying from the store does not work for the organization. Claude for Outlook is the add-in that brings Claude into the Outlook inbox and calendar. The administrator downloads the manifest from https://pivot.claude.ai/manifest-outlook.xml, saves it to a secure location, and then uploads it in the Microsoft 365 Admin Center.